Top-level `cache_control` on a message thread takes effect only above a size threshold. Nothing is cached until the full conversation, counted together with `system` and `tools`, reaches the minimum cacheable length. Message threads are a beta Messages API feature (header `message-threads-2026-08-12`) in which continue requests carry only new messages and omit `system` and `tools`. The threshold is still measured against the full conversation, including those two fields.